The chat helper on a bicycle shop's website answers questions about frame sizes and tire widths. It runs on a Claude model that the freelancer who maintains it picked long ago. She now wants it on Claude Sonnet 5.6, and her first idea is to swap the model and find out by trial and error what else needs attention.

There is a better starting point on Claude Platform. Anthropic's documentation has a Claude Sonnet 5.6 migration guide, devoted to that one model and meant for moves from previous Claude versions. It sits among the migration guides next to separate ones for Claude Opus 5.6 and Claude Haiku 5.5, plus a shared one for Claude Fable 5.2 and Claude Mythos 5.2. Her target is Claude Sonnet 5.6, so she reads the guide with that name. For performance comparisons between models, she can review the Models overview.